After a cleanup, a hair salon's appointment bot still advertises an action whose Python handler was deleted. When that name arrives, the dispatcher falls off the end and returns nothing, and the empty value is passed along as if it had worked.

An unrecognized tool name can be treated as an ordinary tool failure. The error-handling version of Anthropic's calendar agent for the Claude API ends its dispatcher by raising, and the hand-written loop catches the exception and reports it in a `tool_result` with `is_error`, the flag marking a failed call:

```python
def run_tool(name, tool_input):
    if name == "list_calendar_events":
        return {"events": []}
    raise ValueError(f"Unknown tool: {name}")

# inside the loop, for each tool_use block
try:
    result = run_tool(block.name, block.input)
    tool_results.append({"type": "tool_result", "tool_use_id": block.id,
                         "content": json.dumps(result)})
except Exception as exc:
    tool_results.append({"type": "tool_result", "tool_use_id": block.id,
                         "content": str(exc), "is_error": True})
```

No separate code path is needed for missing handlers.